**I had a Cowork project stored on my computer. If it moves to my Claude account, does what Claude remembered about it come along, and is it still only usable in Cowork?**

The memory comes along on one condition: memory has to be on. When a project moves from your computer to your Claude account, a copy of its memory goes too, if memory is on.

As for where you can use it, Projects aren't tied to a particular mode in the unified Claude experience, where chat and Claude Cowork share a single conversation. They work in every conversation, whether you're asking a quick question or handing Claude multi-step work such as a report or a spreadsheet.